**I've designed plenty of REST APIs, and this one puzzles me. Revealing an MCP tunnel's token only reads data, so why does Anthropic's Admin API make me send a POST?**

The method choice is deliberate. Reveal Tunnel Token, at `/v1/organizations/tunnels/{tunnel_id}/reveal_token`, is exposed as `POST` so that the tunnel's connection token does not show up in the access logs of intermediaries between your client and the API.

In behavior it is still a read: it returns the current connection token, and calling it again yields the same value until the token is rotated. Keep in mind that this Admin API endpoint is deprecated. It has been superseded by `/v1/tunnels` on the Claude API and will be removed when the migration window is over.